The Rust SDK for the Claude API has no tool runner. The tool runner is a beta SDK helper that runs tools when Claude calls them, handles the request/response cycle, manages conversation state, and provides type safety and validation. Rust applications use the manual loop instead, in which the application itself handles tool calls, tool results and conversation management.